# Support reply: "My worker restarted in the middle of a paused thread turn"

**Question.** Our worker uses message threads with Resumable Messages (beta) on `claude-opus-5-6`. It restarted after a turn paused. How do we pick the turn up?

**Reply.** It depends on what the worker saved. The thread keeps the complete blocks, while the resumption token lives with you. Persist the conversation and the complete blocks as well, because the thread's server storage runs out much sooner than the token.

With the token and the ID of the latest paused response, send a continue request. `messages` is empty, and `system` and `tools` are absent:

```json
{
  "model": "claude-opus-5-6",
  "max_tokens": 32768,
  "messages": [],
  "thread": { "type": "continue", "previous_message_id": "msg_01XFDUDYJgAACzvnptvVoYEL" },
  "resumption": { "type": "enabled", "token": "Er0BCkYIBxgC..." }
}
```

Include `message-threads-2026-08-12` and `resumption-2026-10-08` as beta headers, as on all requests of the thread.

Should it fail, read the error. For an `error_code` prefixed `thread_`, use the thread error table. If that process yields a newer response, it counts as the turn's next response, and if it paused, its token is the one to use afterward. For `resumption_` codes, 429 errors and 5xx errors, use Resumable Messages troubleshooting.

If you decide to abandon the turn and it had produced no complete block, leave its `assistant` message in your copy of the conversation with `content` empty.

Code that works through the Claude SDK's thread helper doesn't build this body. The helper supplies the token, and you resume by creating a new tool runner on the thread or by sending a request without messages.